The quick-reference best practices in the plugin-dev agent-development skill give authors of Claude Code plugin agents a list of dos and don'ts. It recommends naming 2-4 trigger scenarios as prose in the description, placing detailed worked scenarios as prose bullets in a "When to invoke" body section, setting the model to `inherit` unless there is a specific need, and choosing tools by least privilege, which means the minimum needed. It warns against generic descriptions without trigger scenarios, one color for all agents, unnecessary tool access and skipped testing.